**The expiry on Claude message threads apparently varies. Is there any hard ceiling on how long the contents exist?**

Yes, one hour. Message threads, a beta feature of the Claude Messages API, keep a conversation on the server between turns, and the API chooses each thread's expiry. Regardless of that choice, the conversation, the system prompt and the tools are deleted no more than 1 hour after the thread was last used.

While the thread exists, those contents sit in memory only. They are encrypted under a key that the server manages, and nothing is written to durable storage. Even so, message threads are classed as not eligible for zero data retention (ZDR).